`Notes.Read` and `Notes.Read.All` are the optional OneNote read scopes of the local Microsoft 365 connector for Claude Desktop. `Notes.Read` lists the notebooks, sections, and pages in the user's own OneDrive and reads a page. `Notes.Read.All` lists and reads the notebooks of a team, a SharePoint site, or another user, where the user can open them. Both require Claude Desktop 19.9903.0 or later, and admin consent in Microsoft Entra should come before either is listed in `scope`.